**We'd love to run Claude Tag through a third-party provider and call the bot something on-brand in Slack, with our own logo. Where are those settings?**

Neither option exists. Claude Tag runs on Anthropic's first-party service, and it isn't available through third-party deployments.

Branding is fixed too. The Claude app's name, its @-handle, and its avatar in Slack can't be changed, and there is no per-workspace rename setting. People in your workspace will see and mention the app under its standard identity. The controls you do have concern where and for whom it works, such as who in the workspace can use Claude and which channels it has been added to.